When a Go application wants to process Claude's output event by event, it opens a stream and iterates over it. The call that opens the stream returns a single value, so errors are detected afterward by inspecting `stream.Err()`. In the Anthropic Go SDK this call is `client.Messages.NewStreaming`. Below, `params` is an `anthropic.MessageNewParams` value:

```go
stream := client.Messages.NewStreaming(context.TODO(), params)
for stream.Next() {
	fmt.Printf("%+v\n", stream.Current())
}
if stream.Err() != nil {
	panic(stream.Err())
}
```